An internal setup tool for a restaurant menu writer prints "request failed" whenever linking a Claude workspace to the company's Google Cloud Storage bucket goes wrong. Its author wants it to tell operators what to do next.

For an Admin API attach under Enterprise Frontier Safeguards (EFS, in beta), read `error.details.error_code`. EFS requires Anthropic Human Review to be off, and three codes can involve that setting:

- `human_review_on_with_external_storage`: the request itself needs a change. Set `human_review` to type `disabled` in the same request.
- `approval_required`: get Anthropic's approval to turn Anthropic Human Review off.
- `workspace_policy_violation`: your organization's policy refuses the request, for example because it requires Anthropic Human Review. Change the policy first.

Only the first is fixed by editing the request. Unless the `message` lists changes that were saved, a request failing with one of these codes changes nothing.